**From an experienced agent builder:** My Claude agent on Amazon Bedrock's `bedrock-runtime` endpoint holds very long sessions. Can I ask for a summary at a moment I choose, and what does the round trip look like?

**Response:** Compaction on demand does this. It's a beta feature limited to supported models, which appear in the Amazon Bedrock (`bedrock-runtime`) entry of its availability list. Call it through the InvokeModel API, since the Converse API isn't an option for it. Your request asks for a summary, and the response contains a single `compaction` content block. As the session continues, each later request that includes that block must also send the `compact-2026-09-04` beta, in the same way as on the summary request.